**Q: I'm new to Claude Projects. One of my threads needs to reach a host on the network. Where do I change what it's allowed to reach?**

Configure the cloud environment. A project is one ongoing conversation in which Claude starts a thread for each task, and each thread is a Claude Code cloud session unless you let Claude run it on your computer. What those cloud threads can reach on the network is controlled by their cloud environment, so that is where you change it.

If several threads stalled on the same missing access, fix the environment once, then send a single thread before resending the remaining work as new threads. Projects are in public beta on Pro, Max, Ultra, Team, and Enterprise plans.